Keeping inference inside the United States on Claude in Microsoft Foundry is a deployment choice, since the `inference_geo` parameter doesn't apply on that platform. The choice carries a 1.1x price multiplier, matching what `inference_geo: "us"` costs on the first-party Claude API. The multiplier is charged on deployments hosted on Azure that use the deployment type named US Data Zone Standard.